**`chat:killAgents` in Claude Code**

`chat:killAgents`, an action in Claude Code's `Chat` keybinding context, stops all background subagents running in the session. It also turns off artifact auto-replies for the rest of that session. The default shortcut is Ctrl+X Ctrl+K, which has to be pressed twice within 3 seconds to confirm. It can be pressed while a background subagent's permission prompt is open.